# TypeScript and Python compared in the mcp-builder skill

Anthropic's mcp-builder skill, in the anthropics/skills repository on GitHub, guides Claude through building MCP (Model Context Protocol) servers in either TypeScript or Python. The workflow has the same phases in both languages, while the libraries, guides and commands differ.

| Topic | TypeScript | Python |
|---|---|---|
| Input schema library | Zod | Pydantic |
| First build check | `npm run build`, to verify compilation | `python -m py_compile your_server.py`, to verify syntax |
| Extra check | Self-check script from the v2 guide, for v2 projects | None listed |
| Testing tool | MCP Inspector, started with `npx @modelcontextprotocol/inspector` | MCP Inspector |

**What stays the same.** Whichever library defines a tool's input schema, the skill asks for constraints, clear descriptions and examples in the field descriptions.

**The TypeScript guides.** There are two of them. The TypeScript Implementation Guide (SDK v2) targets `@modelcontextprotocol/server`. It explains project setup and the server factory, tool design with Zod 4 schemas, and resources, prompts and notifications. Its complete example serves stdio and Streamable HTTP, plus bearer auth. It also supplies the self-check script that is run against the built server, a v1 → v2 translation table, migration steps and a quality checklist. An equivalent v1 guide is kept for existing projects on `@modelcontextprotocol/sdk`.

**The Python guide.** One document, the Python Implementation Guide, covers Python with FastMCP. It shows server initialization patterns, Pydantic model examples and the registration of tools with `@mcp.tool`, and it includes complete working examples and its own quality checklist.